# Performance note: where CMEK latency comes from

Turning on customer-managed encryption keys (CMEK) adds a network dependency to Anthropic's handling of stored data. This note describes what contributes to the delay and which parts a customer can influence.

## The round trip

Anthropic encrypts stored data with data keys, and under CMEK your key wraps (encrypts) them. Writing or reading data means that Anthropic asks your key management service (KMS) to wrap or unwrap a data key. Each of those operations goes out to the KMS and back, which can add a little latency to reading and writing stored data.

## The distance

For Claude Platform and Claude Enterprise, Anthropic's end of the exchange is fixed: all encryption operations are processed in US regions. Your end depends on where you create the key. A key outside the US is permitted, and it comes at some cost in latency. Consider a team in Europe that creates its key near its own office. The team's proximity to the key does not shorten the trip, because Anthropic makes the calls. Anthropic's CMEK setup page for each KMS names the lowest-latency regions, and those are the ones to compare before creating the key.

## The provider

Three services can host the key: AWS KMS, Google Cloud KMS, and Azure Key Vault. Your provider might charge for the key, so a comparison of hosts should include the provider's pricing along with its regions.

## A separate question

Teams comparing hosts sometimes also ask about cryptographic standards such as FIPS. The CMEK whitepaper in Anthropic's Trust Center, at https://trust.anthropic.com/resources, covers them.